**Q: Outline of the Background section in Anthropic's trial protocol skill?**

The clinical-trial-protocol skill, in the healthcare plugin of the anthropics/healthcare repository, gives Section 2.2, Background, five lettered subsections:

- A. Disease/Condition Overview
- B. Current Standard of Care
- C. Device Background (devices only) or Drug Background (drugs/biologics only)
- D. Rationale for Current Study Intervention
- E. Similar Clinical Trials and Lessons Learned

Subsection C exists in two versions, and the type of intervention decides which one a protocol gets. Citations and NCT numbers, the identifiers of trials registered on ClinicalTrials.gov, are drawn from the skill's Step 1 clinical research. Claude reads that research from the file `waypoints/01_clinical_research_summary.json` before writing.